The S&P Global connector gives Claude Cowork access to a company's earnings data. With it, Claude can pull both the earnings release and the earnings call transcript during a Cowork session. The connector has to be enabled for the post-earnings model update workflow, in which Claude checks those two documents against a financial model held in an attached folder. A prompt step such as "Pull the earnings release and call transcript from S&P" starts the retrieval.